An integration that pulls organizations, roles, groups, or effective organization settings from the Compliance API needs a Compliance Access Key with the matching scope. Group members are a separate case, since they fall under `read:compliance_user_data`. For the organization, role, group, and effective-settings endpoints themselves, create the key with `read:compliance_org_data`.